The approved base image at Marco's engineering firm ships an older git, and upgrading it takes a change request. Before filing one, he wants to know whether hosting coding sessions on that image requires it.

For a Claude Code self-hosted runner (public beta, Team and Enterprise plans), the minimum Git version on the runner host depends on the features in use:

* SSH commit signing with `--configure-git` requires Git 2.34 or later.
* `--use-anthropic-git-proxy`, which asks Anthropic to serve git for github.com repositories, requires 2.32 or later.
* Resuming sessions from branches pushed by `--push-outcome-on-release` requires 2.29 or later.

Git 2.24 is sufficient if Marco omits all three and manages git identity himself. He plans on signed commits through `--configure-git`, so he requests 2.34 or later. Runners behind a self-hosted Agent Proxy have a git version listed in their own runner requirements, which he would check separately.